A theater's production assistant talks to three MCP servers. One signs stage managers in with OAuth, one accepts a pasted key, and the third should be called by the agent in its own name.

Vaults in Claude Managed Agents (beta, header `managed-agents-2026-04-01`) store credentials that a session references by ID, and they offer a type for each case:

| Type | Fits |
|---|---|
| `mcp_oauth` | A server that uses OAuth 2.0 |
| `static_bearer` | A server that accepts a fixed bearer token |
| `wag` | An OAuth-protected server that the agent calls as itself |

All three are keyed by `mcp_server_url`. When the agent connects to a server at that URL while the session runs, the token is injected automatically.

`wag` is set up through workload authorization grants and differs from the other two: the developer stores no token, and the agent acts as itself instead of as a user.